**Support thread: four replies about a study-guide bot on the Claude Files API**

A developer wrote in about a Python bot that stores lecture notes with the Files API and passes them to Claude by `file_id` in Messages API requests.

> The exam moved back two weeks. Can I extend the expiry on my notes?

No. The value of `expires_in_seconds`, the upload parameter that sets a file's expiry, is fixed when the file is uploaded. After that time passes, any message that references the file fails. To cover the new date, upload the notes again with a longer expiry and use the new ID.

> Students want citations from the notes. Where does that setting go?

It goes in the Messages API request, on the `document` content block that holds the `file_id`. Here `uploaded` is the object returned by `client.files.upload()`:

```python
{
    "type": "document",
    "source": {"type": "file", "file_id": uploaded.id},
    "citations": {"enabled": True},
}
```

> I'm switching to `AsyncAnthropic`, the SDK's async client. How should I hand over the file?

Give the `file` argument a `pathlib.Path`, such as `Path("notes.pdf")`, or any other `PathLike`. You don't need to open it, since the SDK reads it on your behalf, and this form is async-safe with `AsyncAnthropic`.

> My department may move the bot to Amazon Bedrock. Will this design carry over?

It won't. Neither Amazon Bedrock nor Google Vertex AI offers the Files API, so the pattern of uploading once and referencing by `file_id` isn't possible on those platforms.